**A Bundle looks different from last week. A Bundle object has `updated_at`, but is that my only trace?**

No. A change to a Claude Tag Bundle records events in the Claude Tag Activity Feed. A Bundle is the named set of access, such as connectors, repositories and plugins, that Claude uses in the Slack channels or workspaces where it's attached.

The `updated_at` field on a Bundle is a single timestamp, such as `2026-09-30T13:02:47Z`, so look to the Activity Feed for the recorded events. The Claude Tag Activity Feed events reference lists the events that a Bundle change records, and it's the place to match what you see to a specific kind of change. The Claude Tag API is in beta and is available to Claude Enterprise organizations only.